A data scientist compares a tutorial notebook with the test configuration stored next to it and sees that the model settings do not line up. He needs to know what each one actually used before he quotes any results to his team.

In the classification guide of Anthropic's claude-cookbooks repository, the two differ. The notebook, `guide.ipynb`, used Claude Haiku with default sampling settings. The checked-in Promptfoo configuration, `promptfooconfig.yaml`, is the recorded temperature sweep on `claude-haiku-4-5`. A temperature sweep is a set of runs at different values of the `temperature` sampling setting.

He finds this under providers, the part of the configuration that names the LLMs Promptfoo connects to. One warning applies before re-running it: the evaluation's README says current models reject a non-default `temperature`, so on Claude Haiku 5.5 those lines should be dropped.